Recipe developers at a wholesale bakery share one sprawling claude.ai chat, and the quarterly summary tool needs only the messages from April through June. Today it downloads the entire conversation, discards most of it and reverses what is left.

The server can do both jobs. The Compliance API's Get chat messages endpoint takes range bounds on `created_at.*` or `updated_at.*`, where the suffix is `gt`, `gte`, `lt` or `lte`. A separate `order` parameter accepts `asc` or `desc`. This request returns the second quarter, newest message first:

```bash
curl --fail-with-body -sS -G \
  "https://api.anthropic.com/v1/compliance/apps/chats/$CHAT_ID/messages" \
  -H "x-api-key: $ANTHROPIC_COMPLIANCE_ACCESS_KEY" \
  -H "anthropic-version: 2026-10-21" \
  --data-urlencode "created_at.gte=2026-04-01T00:00:00Z" \
  --data-urlencode "created_at.lt=2026-07-01T00:00:00Z" \
  --data-urlencode "order=desc"
```

Only Claude Enterprise organizations can call it, using a Compliance Access Key created in claude.ai with the `read:compliance_user_data` scope.